**65,536 characters of remembered input**

Splitting a command across several sends to an open child process does not hide it in Claude Code. The newest 65,536 characters sent to the child, minus refused sends, are joined to each new send, which is also judged alone. A config folder variable followed later by a settings file name is refused just as a single text is. After a third send in that span is cut short, fails or is raised beside another, or if the open went unheard or has ended, all `user`-tier sends are refused until close. The sec-default mod does this by hearing `$.process.open` and each send as `process.spawn`.